A validator in a procurement-assistant company's review dashboard rejects every misuse report from the Google Cloud deployment as malformed. It was built around Claude Platform conventions, and it expects IDs that start with `rvc_` and folders named for the organization.

These reports are Safety Cases, which Enterprise Frontier Safeguards (EFS), in beta (Preview on Google Cloud), produces when automated review finds possible misuse. On Claude Models on Google Cloud (Google managed), they differ from Claude Platform in three ways:

- Bucket paths contain no organization ID. Cases arrive in `gs://YOUR_BUCKET/review-cases/`, and responses go to `gs://YOUR_BUCKET/review-responses/CASE_ID.json`.
- A Safety Case's ID is a UUID, and it doesn't start with `rvc_`.
- The Safety Cases API isn't available.

The dashboard needs to accept UUIDs, drop the organization segment from its paths, and read and write files in the bucket.